The scheduling tool for a ferry operator's crew-roster agent has a normal-looking hostname, but DNS answers with an internal address. The developer has already put the host on the list of permitted tool servers and wonders what else an internal address calls for.

Self-hosted Claude Managed Agents has a second list for this case. `mcp.private_hostnames` names the hostnames from `mcp.allowed_hostnames` that can resolve to a private address. The scheduling host therefore appears in both settings: the first list lets the server connect to that MCP server, and the second lets the name resolve privately.

`mcp.private_hostnames` is file-only, with no environment variable and no default. It goes in `compose.config.yaml` on Docker Compose, or in the `server.config` value of the server Helm chart on Kubernetes. The servers need a restart after the edit, followed by a check that they started.